**Test plan for a Compliance API local session client**

Use these cases before shipping code that lists local sessions, the conversations that Claude Enterprise users run on their own machines.

**Baseline request**

```bash
curl --fail-with-body -sS -G \
  "https://api.anthropic.com/v1/compliance/apps/sessions/local" \
  -H "x-api-key: $ANTHROPIC_COMPLIANCE_ACCESS_KEY" \
  -H "anthropic-version: 2026-10-21" \
  --data-urlencode "created_at.gte=2026-07-01T00:00:00Z" \
  --data-urlencode "limit=100"
```

It lists sessions created since the given date. The cases below vary this call or mock its reply.

1. **Parsing.** Expect `data` and `next_page`. Every item carries `type` (`compliance_local_session`), `id`, `organization_uuid`, `workspace_id`, `user` with `id` and `email_address`, `product_surface`, `created_at`, `updated_at`, and a `tags` object. Include fixtures where `workspace_id` and `email_address` are `null`.
2. **Timestamp format.** The client must emit RFC 3339 values with a UTC offset, which is required for `created_at.gte`, `created_at.gt`, `created_at.lt`, and `created_at.lte`.
3. **Reversed window.** An upper bound earlier than the lower bound produces 400 Bad Request.
4. **Equal bounds.** The same instant is valid for `created_at.gte` plus `created_at.lte`. With `created_at.gt` or `created_at.lt` in the pair, expect 400.
5. **Feature unavailable.** Mock a 404 whose message is `Local sessions are not available.` The list, retrieve, and messages endpoints all send it when the parent organization lacks local sessions, so the client should report that condition rather than a missing ID.
6. **Temporary failure.** Mock a 503, which those endpoints return while session listings or captured content are temporarily unavailable. The client must not record the result as empty.
7. **Stale cursor.** Advance the clock more than 24 hours past the start of a walk. The server would still take the cursor but re-evaluate it against the current retention boundary, possibly skipping sessions whose oldest retained activity is close to aging out. The client therefore has to enforce the 24-hour limit itself.